Strategy is one of the capabilities that the Claude marketplace listing names for the Craft.io integration for Claude. Its role is to align tactical work with high-level strategy. The listing says it does so by managing four kinds of things in Craft.io, a product management platform: portfolios, initiatives, objectives and key results.